**Q: I summed Claude Tag activity across all users and got less than the `/summaries` count. Did I drop a page?**

The gap can appear even when you fetch every page. In List User Activity (`GET /v1/organizations/analytics/users`, a beta Claude API endpoint that needs a Claude Enterprise plan and the `read:analytics` scope), the optional `claude_tag_metrics` field covers Claude Tag activity in Slack by users who have linked a Claude account.

Activity by Slack users who have not linked an account appears only in the `/summaries` Claude Tag counts, so the per-user rows do not add up to those counts. Use `/summaries` when you need unlinked Slack users included. On deployments that do not offer Claude Tag reporting, `claude_tag_metrics` is omitted from the response entirely.